**Q: I'm new to the Zoom Video SDK for web and keep hitting errors I can't decode. One mentions the meeting state, one says parameters, and one says locked. What are they telling me?**

All three appear in the Video SDK web error reference of the Zoom plugin for Claude. `IMPROPER_MEETING_STATE` means you are not in a meeting, and its common cause is making a call at the wrong lifecycle stage. The plugin's checklist gives the expected order as `createClient() → init() → join() → getMediaStream()`. `INVALID_PARAMETERS` means the parameters were wrong, with a bad user ID as the example cause. `OPERATION_LOCKED` means the property is locked, which commonly happens because the feature is disabled.